Every time her refactoring agent finishes, Mei checks whether one of its shell commands has overwritten `release.json`, a hand-maintained file in the project folder where the session runs. She keeps a backup copy and restores it when needed.

With the TypeScript Agent SDK she can block those writes instead. In the `sandbox` option, the `filesystem` setting (type `SandboxFilesystemConfig`) has a `denyWrite` property: a list of file path patterns that are denied write access, `[]` by default. One detail matters for her case. To block sandboxed writes to a file in the session's working directory, she has to list the file's absolute path.

```typescript
options: {
  sandbox: {
    enabled: true,
    filesystem: {
      denyWrite: ["/home/mei/storefront/release.json"]
    }
  }
}
```

Her project lives in `/home/mei/storefront`, so the entry spells out the full location rather than just `release.json`.